According to the clinical-trial-protocol skill in Anthropic's anthropics/healthcare repository, the approval sequence in protocol Section 10.6 depends on a device's risk class. For a Significant Risk (SR) device, the investigational device exemption (IDE) goes to FDA for a 30-day review, institutional review board (IRB) approval follows, and then the study begins. For a Non-Significant Risk (NSR) device, the study begins once the IRB has given approval with an NSR determination.